# Sequence: from outside counsel's status document to a board update

This sequence shows how information moves through the integration-management skill in Anthropic's corporate-legal plugin (claude-for-legal repository), which keeps a tracker of post-closing M&A legal work.

**First, a status document arrives.** Outside counsel or the owner of a workstream sends a written update, and the attorney uploads it using the skill's `--update` mode.

**Next, the items are matched.** The skill directs Claude to read the document and connect what it describes to tracker entries. Two keys are used: the counterparty name, or the description of the workplan item. Matched entries have their status fields updated.

**Then, leftovers are flagged.** An item with no counterpart in the tracker gets a flag, because it may be something new that should be added.

**After that, a status report is run.** The `--report` mode draws on the tracker alone. The skill does not open the contracts at report time, which means a contract's reported status reflects what the attorney has updated in the tracker and nothing more recent.

**Last, the tracker is exported.** Mode 5 produces a flat CSV or a markdown table:

```
/corporate-legal:integration-management --export [--format csv|table] [--section all|consents|contracts|workplan]
```

Omitting both options yields every section in CSV. An attorney who wants only the consents as a markdown table would use `--format table --section consents`. The skill calls the export its shareable format and regards it as suitable for a board integration update, as well as for outside counsel or corporate development.